The `anthropic-user-profile-id` header can go missing between your code and the Claude API without any sign in the response. A proxy or gateway can drop it, and a code path you overlooked can leave out the end customer's `uprof_` user profile ID altogether. Because the response doesn't repeat the ID, a successful call is not proof that the ID arrived.